**The policy is edited, but the banner is still there**

Samir has just added `NT VIRTUAL MACHINE\Virtual Machines` to **Log on as a service** in Group Policy, so that Claude Desktop's virtual machine can start on Windows. A data analyst messages him that **A Windows security policy is blocking Claude's workspace** is still on her screen.

The change has to be applied and checked in order:

1. Apply the Group Policy change by running `gpupdate /force` in a Command Prompt on her device, or by restarting the device.
2. When the changed policy has reached the device, run the readiness check again and confirm that the **VM service logon right** line reads "SeServiceLogonRight granted".
3. Have her restart Claude Desktop and start a task.

If the banner still appears, Samir generates a diagnostic report through **Help → Troubleshooting → Generate Diagnostic Report** on her device, reviews its files, and sends it to his Anthropic representative.